**Explainer: a cost and a cause are different measurements**

Anyone who uses prompt caching on the Claude API ends up asking two things: did this request read from the cache, and if it did not, why? Separate response fields answer them.

The first answer comes from `usage.cache_read_input_tokens`. Prompt caching reduces latency and cost on one condition: the start of the prompt must be identical, byte for byte, to a recent request. When that condition fails, the counter falls to zero. Without cache diagnostics, that zero is all a developer receives, and it carries no hint about which part of the request moved.

Very little has to move. Two tool definitions swap places, a template writes the current time into the system prompt, or code edits a message from earlier in the conversation, and the cache is invalidated with no warning.

Cache diagnostics supplies the second answer. For every request that includes a `diagnostics` object, the API keeps a lightweight fingerprint keyed by the response `id`. When the following request passes that `id` as `diagnostics.previous_message_id`, the API fingerprints the new request, sets the two side by side, and describes the first divergence in the response's own `diagnostics` object. The report places the change in the model, the system prompt, the tools or the message history, which lets the developer repair the root cause without guessing.

Neither field replaces the other. The comparison examines how the two requests are structured, and it does so independently of whether the cache was hit. For that reason the `diagnostics` result should be read together with `usage.cache_read_input_tokens`.